A developer building an internal admin console for a real-estate assistant stores the "why" of each Anthropic access record as free text, fearing arbitrary values. That makes filters and charts awkward.

Access Transparency events on the Compliance API Activity Feed, both `anthropic_access` (a human view by Anthropic personnel) and `cmek_preserve` (content preserved beyond standard retention), carry a `reason_code` field that is an enum. The set is closed and has four values:

- `safety_review`
- `incident_response`
- `policy_violation_investigation`
- `csae_report`

He can therefore model the column as those four values and build a filter with one option for each. The set being closed does not mean it can never grow: Anthropic will update its Access Transparency documentation if it introduces a new code, so that is where he would learn of a fifth value.